**Q: So the clock check in Claude for Manufacturing setup compares one event across two systems, and if the times disagree my timezone answers were wrong. Correct?**

That's right. The `onboarding` skill calls it the offset self-check, or clock-skew check, and runs it after the time interview in Step 4. Claude takes one event recorded in two systems, converts both timestamps using the time declarations you just gave, such as each source's timezone and whether its timestamps are zone-aware or naive, and reports the skew it observes. A non-zero skew means the declared time configuration is wrong. The skill describes catching that error at this point as the entire purpose of the step.